**Beyond the basics like video and chat, what else can I switch on in the Zoom Video SDK UI Toolkit without a paid plan? I'm mostly curious about breakout rooms and invite links.**

Both are there, and neither needs a paid plan. In the Zoom Video SDK UI Toolkit, components are toggled through the `featuresOptions` object in the session config. The `subsession` component adds the breakout rooms button, and `invite` handles inviting via link. Four more extras also work without a paid plan: `theme` offers theme color selection, `feedback` shows a session feedback form, `troubleshoot` provides Zoom Probe SDK troubleshooting, and `playback` handles media file playback.